**Sizing a Kubernetes memory quota for three 0.20.0 servers**

Three servers of self-hosted Claude Managed Agents 0.20.0 need 18 GiB of allowance under a Kubernetes quota or policy that caps memory, because each requires 6 GiB to be allowed or it won't start. When raising the cap isn't possible, you can stay with the previous limits on memory and session size. Do that by giving the chart value `server.resources.limits.memory` the value `4Gi`.